**Four beliefs about the `ant` CLI that do not hold**

`ant` is Anthropic's command-line client for the Claude API. The assumptions below are natural ones, and each leads to a wrong result.

**"`--limit 10` gives me ten results."** List endpoints in `ant` auto-paginate, meaning that the CLI fetches further pages on its own. `--limit` only tells the server how large each page is. The total is capped by the global `--max-items` flag:

```sh
ant beta:agents list --max-items 10 --format json
```

**"Output flags always take effect."** At a terminal with no `--format`, list and retrieve commands open `explore`, an interactive terminal interface. Before `ant` 2.17.0, `stream` opens it too. On lists and streams, `explore` disregards `--max-items`, `--transform` and `-r`. That is why the command above ends in `--format json`: on a list, it brings those flags back into play.

**"Beta endpoints need me to add a header."** Typing the `beta:` prefix is enough, because the CLI supplies the matching `anthropic-beta` value. Reach for `--beta <header>` only when you intend to replace what it would have sent.

**"`--debug` scrubs secrets."** It hides `Authorization`, `X-Api-Key`, `Cookie` and a few other request headers, and nothing more. The stderr trace shows request and response bodies unaltered, including prompts, uploaded files and vault secrets. Response headers are unmasked as well, and so are other request headers, for instance a token placed in `ANTHROPIC_CUSTOM_HEADERS`. Inspect the trace before passing it to anyone.